**A correctly spelled model ID can still return 404**

A 404 `not_found_error` from Claude Models on Google Cloud (Anthropic managed) does not have to mean a typo in the model string. The same error comes back when the Anthropic organization behind the request has no access to the model it asked for. Keep this in mind for the limited availability models, which are the Claude Mythos family: `claude-mythos-5`, `claude-mythos-5-1` and `claude-mythos-5-2`.